**Our gateway returns `retry-after: 120` when it's busy, and Claude Code shows the error right away instead of waiting. Why?**

The value is over the threshold. Normally Claude Code waits at least as long as `retry-after` says before making its next automatic retry. When the value is above 60, though, it stops retrying and shows the error immediately. Sessions running with `CLAUDE_CODE_RETRY_WATCHDOG` are the exception to that cutoff.

If you want automatic retries to continue in ordinary sessions, return 60 or less. Your format is already right: a gateway for Claude Code should send `retry-after` as a whole number of seconds, not as an HTTP date.